**Lab exercise: have an agent clean a CSV in Claude Managed Agents (TypeScript, beta)**

*Goal:* give an agent in a cloud environment a spreadsheet of survey answers and ask it to remove duplicate rows.

**Step 1. Upload, then attach.** The file goes to the Files API first. The returned ID then appears in the `resources` array when the session is created, next to `agent` and `environment_id`.

```ts
const file = await client.beta.files.upload({
  file: fs.createReadStream("survey.csv"),
});

const session = await client.beta.sessions.create({
  agent: agent.id,
  environment_id: envId,
  resources: [
    { type: "file", file_id: file.id, mount_path: "/raw/survey.csv" }
  ],
});
```

**Step 2. Work out the real location.** Every `mount_path` is rooted under `/mnt/session/uploads/`, so this file sits at `/mnt/session/uploads/raw/survey.csv`. The `raw` directory is created automatically. Had `mount_path` been left out, which is allowed, the path would be `/mnt/session/uploads/<file_id>`. A value that is set should be absolute.

**Step 3. Write the prompt.** Use the full location: "Remove duplicate rows from `/mnt/session/uploads/raw/survey.csv`." Neither `/raw/survey.csv` nor a bare `survey.csv` identifies the file. The first omits the uploads root, and the second does not point there either, since the agent's working directory defaults to `/workspace`.

**Step 4. Name a destination.** Mounted files are read-only, so the agent cannot clean the CSV in place and saves the modified version to a new path. Extend the prompt with "Save the result as `/mnt/session/outputs/survey_clean.csv`" so that the cleaned copy lands where the Files API captures it.

*Check your understanding:* where does `mount_path: "/data.csv"` put a file? The answer is `/mnt/session/uploads/data.csv`.